**Q: I've used plenty of REST APIs, so I expected updating a vault credential to be a PUT or PATCH. My request logs from the Anthropic Go SDK show a POST. Is that a bug?**

No, POST is correct. `client.Beta.Vaults.Credentials.Update`, a beta method in the Anthropic Go SDK, sends POST /v1/vaults/{vault_id}/credentials/{credential_id}. Its read counterpart, `client.Beta.Vaults.Credentials.Get`, uses the identical path with GET, so the verb is what separates the two requests.

```go
var getParams anthropic.BetaVaultCredentialGetParams // fill in
cred, err := client.Beta.Vaults.Credentials.Get(ctx, credentialID, getParams)

var updParams anthropic.BetaVaultCredentialUpdateParams // fill in
updated, err := client.Beta.Vaults.Credentials.Update(ctx, credentialID, updParams)
```

Here `cred` and `updated` have the same type, `*anthropic.BetaManagedAgentsCredential`.